A team moving a legal review tool from Claude Opus 5.5 to Claude Opus 5.6 may notice shorter output. The newer model writes more concisely, and only in rare cases does that brevity cost detail the reader needs. When it does, the remedy is to tell the model in the system prompt to set no length target and to omit no points. Anthropic supplies wording for this, its full-detail text, which opens "Do not set yourself a word, page or item target." Adding it by default is discouraged, because both length and cost go up.